Structured outputs on the Claude API make Claude's response follow a schema that the developer supplies, but in rare cases a response might not match that schema. On models later than Claude 5.5, a stop reason, the value that says why Claude stopped generating, can indicate when this has happened. That condition on model version matters: the signal is described for models that come after Claude 5.5.